**Why a device lost its trusted status**

When a device that could confirm a user's identity for sensitive actions is taken off that user's account, the Claude Compliance API logs the removal together with its cause. The cause is one of `"user_revoked"`, `"superseded"`, `"org_member_removed"` or `"unspecified"`, and it is reported in the `reason` field. To retrieve these removals from `GET /v1/compliance/activities`, filter `activity_types[]` on `trusted_device_revoked`.